**Q: I'm new to this. If Claude's Enterprise Frontier Safeguards reviews customer content automatically, doesn't the review system keep a copy of that content?**

It is designed not to, according to Meir Amiel, Salesforce's President and Chief Trust and Infrastructure Officer, whose company took part in the private beta. In an interview Anthropic published on December 18, 2026, he said automated review in Enterprise Frontier Safeguards "is designed to be machine-only and ephemeral." Customer content is analyzed in memory for the task and is not retained by the review system. The output is restricted as well: Amiel said what comes out is intentionally limited to defined findings and operational signals, not customer content.